Only one combination escapes the general rule on retention for Claude Managed Agents (beta): a self-hosted deployment that is under Legacy ZDR. Running self-hosted workers without Legacy ZDR does not meet the exception, and neither does Managed Agents usage that is not self-hosted. In every case outside that combination, Managed Agents is not eligible for zero data retention, abbreviated ZDR.